**Customizing HTTP behavior in the Claude Python SDK 1.x**

To set a separate connect timeout, apply limits, swap the transport, mock it in tests or supply an entire HTTP client, a developer hands an HTTP-library object to Anthropic's Python SDK. In `anthropic` 1.x that library is `httpx2`, the maintained fork of `httpx`, and objects built from the old package are the wrong ones. The rule covers `Client` and `AsyncClient` in `http_client=`, `MockTransport`, `HTTPTransport`, `AsyncHTTPTransport`, `Limits` and `Timeout`.

```python
import httpx2
from anthropic import Anthropic, DefaultHttpxClient

client = Anthropic(
    http_client=DefaultHttpxClient(transport=httpx2.HTTPTransport(retries=1)),
)
```